**"It starts background work, a schedule or a goal"**

A Claude Code mod that receives a `deny` message reading `<tool> was not run: it starts background work, a schedule or a goal, and <reason>` had a tool call refused, with the tool's name in place of `<tool>`. On v2.1.304 or later this happens between a user's interruption of a turn and their next input. The promise resolves with the message, so the mod checks the result's `deny` field. Three kinds of call produce it: CronCreate, Monitor, and Bash with `run_in_background: true`, each made through `$.tool.call`.